The treasurer of a community theater is planning her calendar around the holiday shows. She relies on an older link between Claude and the theater's accounting records, and she needs to know how long she can put off replacing it.

Two dates apply to the older Intuit QuickBooks connector, according to the Claude changelog of December 7, 2026. The connector leaves Claude Marketplace on December 22, 2026. It then stops working in January 2027; the changelog gives the month without naming a day. The two events differ, since the connector remains usable until it stops working. Its replacement is the new Intuit QuickBooks plugin, which she can add from Plugins in Claude before connecting her Intuit account. Switching ahead of January 2027 lets her keep using QuickBooks in Claude.